`claude_chat_tags_updated` is the activity in the Compliance API's Activity Feed that tracks changes to the tags, such as a cost code, on a Claude Enterprise chat. It matters because changing a tag might leave the chat's `updated_at` timestamp untouched, and an export refreshed by that timestamp can then overlook the change. One limit applies to project moves: the activity isn't recorded when a chat goes into or out of a project.